A coding assistant on the Claude API carries long conversations, and most of each one is already cached. When the first model declines a turn, the app resends the conversation to a second model. The developer expected the cached history to carry over, but the retry writes the history to a cache again.

Prompt caches on Claude Platform belong to one model. The fallback model, the one that takes over a refused request, has its own cache, so the retry writes the conversation there.

Fallback credit is the feature that fits. It bills the part of the conversation that was already cached at the cache read price instead. Because this app writes its own retry, the developer redeems the credit by sending the token from the refusal with the retry. Server-side and client-side fallback apply the credit automatically.